**Stopping Claude Code on an SSH host whose own sandbox isn't running**

A report alone stops nothing. When a Claude Desktop policy has no sandbox and Claude Desktop (4.16336.0 or later) reports that the sandbox enabled by the SSH host's managed settings isn't running, the session goes on with shell commands unsandboxed. An administrator who would rather have Claude Code not start at all makes the change in the host's managed settings, giving the value `true` to `sandbox.failIfUnavailable`.